**Why does Claude for Manufacturing want a person's name attached to our commercial rates?**

The `onboarding` skill requires every confirmed rate to carry the name of the person who gave it, along with the date. This applies to the labor rate, burden rate, margin rules and downtime cost per hour. When the user hasn't said who is supplying the numbers, Claude is told to ask, in words like "And who should I put down as the source for these?" The skill forbids inferring the name. Saving is also conditional: the rates are written to the plant profile only on an explicit yes, and they are then marked as confirmed with that name and date.